To make an artwork look as though it could be a diagram from an imaginary discipline, Claude is directed to add systematic reference markers and sparse, clinical typography. The imagery itself draws on systematic observation: densely accumulated marks, repeated elements or layered patterns. This guidance is given for the canvas creation step of canvas-design, the static art skill in Anthropic's GitHub repository anthropics/skills.